**Questions and answers: Haiku 5.5, effort, caching and retries in Claude Code**

*What is the default Haiku model on the Anthropic API?*
Claude Code 2.1.293 (October 7, 2026) added Claude Haiku 5.5, with the model ID `claude-haiku-5-5`, and it became the default Haiku model on the Anthropic API. It came with 1M context.

*What did Claude Haiku 5.5 cost at release?*
The price was $0.10/$0.50 per Mtok (million tokens). Prompts over 100K were priced higher, at $0.50/$2.50, so the whole 1M context was not available at the lower rate.

*Can I choose how hard a sub-agent works?*
Yes. The Agent tool, which Claude uses to start sub-agents, gained an `effort` parameter in 2.1.292 (October 6, 2026). Ask for an effort level and Claude runs the sub-agent at it.

*My mod repeats the same system text in every model call. Can it be cached?*
A mod is plugin code that hooks Claude Code events, and 2.1.292 added prompt caching to its `$.model.complete` call. The `prompt` and `system` inputs take blocks of text. Marking a block with `cache: true` caches the request up to that block.

*How do I make Claude Code wait longer after an overloaded response?*
Set `CLAUDE_CODE_OVERLOADED_RETRY_BASE_DELAY_MS`, an environment variable introduced in 2.1.292. It lengthens the base delay of the backoff used when an overloaded (529) request is retried.